Suppose a Claude app under evaluation generates an HTML page, and the reviewer should see it directly beneath the reply that created it. The full report viewer of the claude-api skill's hill-climbing workflow (repeated eval rounds that improve the app) places an output below whichever conversation turn references it. The runner achieves this by adding `attachments` to the producing turn in the case's trace file, the saved conversation. For case 3 in variant `v2`, the turn looks like this:

```json
{"role":"assistant","content":"...",
 "attachments":[{"kind":"html","ref":"v2/out/case_3.html"}]}
```